# Timeline: the life of a Zoom caption panel in React

This sequence follows the `LiveTranscription` component from the live transcription example in the Zoom plugin's video-sdk skill (partner-built, in anthropics/knowledge-work-plugins), which targets the Zoom Video SDK for Web.

**1. Render.** The component asks the SDK client for its transcription client by calling `client.getLiveTranscriptionClient()`.

**2. The subscription effect runs.** It reads the current status to set `isEnabled`, the state that records whether captions are on, and then attaches two listeners.

```typescript
useEffect(() => {
  const status = transcriptionClient.getLiveTranscriptionStatus();
  setIsEnabled(status.isLiveTranscriptionEnabled);

  // handleCaption and handleEnable are defined here

  client.on('caption-message', handleCaption);
  client.on('caption-enable', handleEnable);

  return () => {
    client.off('caption-message', handleCaption);
    client.off('caption-enable', handleEnable);
  };
}, [client, transcriptionClient, interimMap]);
```

Here `interimMap` is the Map that holds captions still in progress.

**3. The user turns captions on.** As long as `isEnabled` is false, the header offers an "Enable Captions" button. A click on it runs `await transcriptionClient.startLiveTranscription()`.

**4. The enabled state changes.** The `caption-enable` event carries a boolean, and `handleEnable` copies that value into `isEnabled`. Once the value is true, the button is no longer rendered.

**5. Captions arrive and the panel scrolls.** A second effect depends on `[transcriptions]`, the state array of final captions. It works through a container reference made with `useRef<HTMLDivElement>`:

```typescript
useEffect(() => {
  if (containerRef.current) {
    containerRef.current.scrollTop = containerRef.current.scrollHeight;
  }
}, [transcriptions]);
```

**6. Cleanup.** The function returned by the subscription effect removes both listeners with `client.off`, passing the same handler references that were given to `client.on`.